Renewing an expired sign-in to an Enterprise Admin Console organization may leave a second sign-in to redo. The expiry also clears whichever of these the developer had in Claude Code: a gateway or Amazon Bedrock proxy sign-in, or an in-app Google, Workforce Identity, or Entra ID sign-in. Running `/login` inside Claude Code brings it back. The exception is a VS Code user whose sign-in passes through the organization's identity provider, Google, or Microsoft Entra ID, who opens a terminal and runs `claude auth login --organization-gateway`.